**Design note: a UI testing environment for Claude's computer use**

**Purpose.** This note describes how to arrange an environment in which Claude tests a web application through computer use, the feature that lets Claude control a desktop directly.

**Components.** The typical arrangement has three parts. A Docker container runs the desktop environment. A browser instance is available for Claude to control. A chat interface carries your instructions to Claude.

**Boundary.** The setup is completely isolated from your main system, and computer use should always run that way. Isolation is a security measure. It allows Claude to interact with websites and applications without risk to your personal data or to the security of your system.

**Input.** What you type into the chat interface should follow three guidelines. State specifically what Claude should test or accomplish. Give each task clear success criteria. Divide a complex workflow into smaller steps that are manageable one at a time.

**Run sequence.** Once Claude has a testing task, it takes a structured approach:

1. It opens a browser and navigates to your application.
2. It executes each test case step by step.
3. It captures screenshots to verify visual behavior.
4. It refreshes the page between tests, which ensures a clean state for the next one.
5. It documents the results with specific details about passes and failures.
6. It provides a summary report with actionable findings.

**Output.** The summary report is material for a person to review, with manual verification of any result that is important.